**Finding a statement by name in an EFS bucket's IAM roles**

Two engineers are tracing permissions in an AWS account where the Terraform file for an Enterprise Frontier Safeguards (EFS) customer-held S3 bucket has been applied. That file came from the **Connect storage** dialog box; the published seven-role copy is for review only.

**Task one: locate `HardDeleteMediaVersions`.** The apply printed a role ARN output for every role: `IngestRoleArn`, `ReadRoleArn`, `MaintenanceRoleArn`, `MediaErasureRoleArn`, `VerifyRoleArn`, `TranscriptsRoleArn` and `ReviewRoleArn`. Following `MediaErasureRoleArn` leads to the inline policy `anthropic-media-erasure`, which has two statements. `HardDeleteMediaVersions` allows `s3:DeleteObjectVersion`, and `ListMediaVersions` allows `s3:ListBucketVersions`. Both stop at `media/*` and `safeguards-data/media/*`. The policy has no object reads, object writes or KMS actions.

**Task two: explain `ReadBucketTags`.** `VerifyRoleArn`, described as "the verifier role," leads to `anthropic-verify`. A comment in the file says Anthropic did not make this call when the file was written and that the grant spares a later update. Four other statements carry that comment: `ReadInventoryManifests`, `ListInventoryReports`, `ReadIntelligentTieringConfiguration` and `DescribeBucketKey`. The first reaches only `manifest.json` and `manifest.checksum` files below `inventory/` and `safeguards-data/inventory/`. The last allows `kms:DescribeKey` and is not tied to S3 by `kms:ViaService`.

**Task three: open the review policy.** A search for a fixed name such as `anthropic-review` finds nothing, because the transcripts and review policies end with the bucket name:

```hcl
name = "anthropic-efs-transcripts-${var.bucket_name}"
name = "anthropic-efs-review-${var.bucket_name}"
```